**Q: I assumed that if I stop the Agent Proxy for maintenance, new Claude Code sessions on my self-hosted runners would still start. Is that right?**

No. With the self-hosted Agent Proxy (public beta), sessions on runners pointed at it don't start while the proxy is stopped. Plan proxy downtime knowing that new sessions on those runners won't begin until it's back.

The exception is a runner that sets this environment variable:

```
SELF_HOSTED_RUNNER_SKIP_AGENT_PROXY_CHECK=1
```

The variable belongs on the runner. A runner that sets it isn't held back from starting sessions by a stopped proxy. Keep in mind that sessions reach their allowed hosts through the proxy, and that under the egress rule a runner's outbound access is limited to the proxy, apart from that rule's exceptions.